**"Do not preamble." in a Claude summarization prompt**

"Do not preamble." is a short instruction in the multi-shot prompt of the Claude Cookbook guide "Summarization with Claude" (August 2024), whose Python code calls `claude-sonnet-5-5`. A preamble is the conversational opening that can come before the actual answer, and the instruction aims to constrain the reply to the answer alone. The guide describes it as often a good idea, and as particularly important when the prompt has few other instructions. It sits directly after the text to be summarized:

```text
Summarize the following text in bullet points. Focus on the main ideas and key details:
{text}
Do not preamble. Wrap your entire summary in <summary></summary> tags.
```